An engineering lead, Wen, had one hour to train developers on reviewing work produced with Claude and three candidate topics: spotting when a check is needed, judging whether output is right, and judging whether anything is missing. He looked for data to help rank them.

The September 2026 Anthropic Education Report "How people check Claude's work" offers one reference point. In its survey module (n=95), Claude Academy respondents rated their own confidence on a 5-point scale. The mean was highest for knowing when to verify, at 3.9. Judging correctness came in between, at 3.7. Judging completeness was lowest, at 3.5.

Wen could give completeness the most time, since respondents felt least sure there. These are self-rated scores from a sample that skews experienced and technical, so they describe that group's confidence and do not measure actual skill.